**`build-report.mjs <flow> --check`**

`build-report.mjs <flow> --check` inspects a flow from the claude-api skill's `/claude-api hillclimb` eval loop and flags the common mistakes in trace format. Traces are the recorded conversations for eval cases, and `<flow>` stands for the flow being checked. In this mode the report is not rendered. The option is a feature of the full viewer, `build-report.mjs`, as opposed to the lite builder, `build-report-lite.mjs`.

```bash
node shared/evals/report/build-report.mjs <flow> --check
```